Whether copy fits a brand voice, or a design follows visual guidelines, is a subjective judgment, and Anthropic says Claude Managed Agents has a feature that works for this kind of quality too. The company considers the same feature particularly useful when a task demands exhaustive coverage and attention to detail. Given a bar such as a set of requirements, a presentation standard, or a structural framework, the agent measures its work against it and corrects itself, with no need for a person to review every attempt. The feature is called outcomes.